# How to retire one scheduled deployment from a laptop or from CI

A weekly report agent in Claude Managed Agents should stay, but its schedule should end. Both objects are managed by the Anthropic Terraform provider on the Claude API.

## Pick the right target

Destroy the `anthropic_beta_deployment`, not the `anthropic_beta_agent`. The deployment is archived permanently, which ends its schedule, so be sure the schedule is finished for good. Destroying the agent would permanently archive the agent and its deployments together. Deletion protection, which some resources have and which is on by default, makes `terraform destroy` stop with an error while it is on.

## From a laptop

Use a login with its default scopes. If your last sign-in used `--scope org:admin` to work on workspaces or service accounts, sign in again without it. That scope is what organization resources need from a login, but it takes the place of the defaults that Managed Agents resources rely on. You also need at least a developer role in the organization or in the login's workspace.

## From CI

Use a federation profile whose rule grants `workspace:developer`. No other scope is accepted for Managed Agents resources, so the `org:admin` rule that a pipeline uses for organization resources won't do.

How the token reaches the provider decides how it is classified:

- A token obtained through the federation environment variables is treated as a federation profile.
- A token placed in `ANTHROPIC_AUTH_TOKEN`, or in the provider block's `auth_token`, is treated as whichever credential produced it. A token from an `org:admin` login remains an `org:admin` login token after you copy it into the variable.